**Input verification in the initiating-coverage skill**

The initiating-coverage skill, part of the equity-research vertical plugin in Anthropic's financial-services GitHub repository, builds an equity research initiation report (a first-time coverage report on a company) through five tasks. Its rule for all of them is stated in bold: "Always verify inputs before starting a task." The skill gives three reasons. A task run without its required inputs wastes time on incomplete work, produces low-quality outputs, and has to be reworked.

What counts as verification depends on the task. Task 1, company research, is independent and needs no check. Task 2, financial modeling, needs historical financials to be available. Before Task 3, valuation, the financial model must exist and be accessible. Task 4, chart generation, needs both the Task 2 model and the Task 3 valuation. Task 5, report assembly, has the widest check, since Tasks 1, 2, 3 and 4 must all be complete.

When a check fails, the skill prescribes four steps:

```
IF prerequisites are missing:
1. Stop the current task
2. Identify which prerequisite task(s) need to be completed
3. Execute the missing task(s) first
4. Return to current task once prerequisites are met
```

The skill also rules out end-to-end execution. It does not support running all five tasks automatically in sequence, and each task must be explicitly requested and verified. According to the skill, this arrangement ensures quality control at each stage, lets outputs be reviewed before work proceeds, allows the workflow to be paused and resumed, and keeps the verification of prerequisites clear.